Five engineers and 2.5 months took an overnight prototype to general availability at Vapi, the enterprise voice agent platform. Dev Seth, Manager, Product Engineering, led the team, and the starting point was a build that CEO Jordan Dearsley had put together in one evening. He had used the Claude Agent SDK, which meant less code to write for the agent loop and for context management, and he credited it with bringing agentic reliability sooner. The product that shipped was Composer, Vapi's Claude-powered assistant for creating voice agents through natural conversation.